`BetaManagedAgentsBedrockUserToolConfirmationEvent` and `BetaManagedAgentsBedrockUserCustomToolResultEvent` are two tool-related event types in the response of the beta Send Events endpoint for Claude Managed Agents sessions on Amazon Bedrock. The first is a tool confirmation, which approves or denies a tool execution that is pending. The second is sent by the client to provide the result of a custom tool execution. Either can appear in the `data` array returned by POST `/anthropic/v1/sessions/{session_id}/events`.